While reading saved agent conversations, Tomasz, a backend developer at a logistics firm, sees some messages twice. His Claude Agent SDK app mirrors transcripts through a `SessionStore`, an adapter that writes transcript entries to his own storage through `append()`.

The cause is retrying. When `append()` rejects, the SDK resends the batch, and a retried batch can re-deliver entries that already landed. The adapter should deduplicate by `entry.uuid` and keep every entry that has no `uuid`. In this TypeScript method, `this.sessions` is the adapter's own `Map`:

```typescript
async append(key: SessionKey, entries: SessionStoreEntry[]): Promise<void> {
  const id = `${key.projectKey}/${key.sessionId}/${key.subpath ?? ""}`;
  const saved = this.sessions.get(id) ?? [];
  const seen = new Set(saved.map((entry) => entry.uuid));
  for (const entry of entries) {
    if (entry.uuid && seen.has(entry.uuid)) continue;
    saved.push(entry);
    seen.add(entry.uuid);
  }
  this.sessions.set(id, saved);
}
```

Only entries whose `uuid` was already stored are skipped.